Most of what you configure with the beta Anthropic Terraform provider lands in state as plain text and shows up in plan output. Vault credential secrets are handled differently: Terraform delivers them to the API, yet neither state nor any plan retains them. Arguments that behave this way are called write-only arguments. On `anthropic_beta_vault_credential`, the secret arguments belong to this group, and `token_wo` and `secret_value_wo` are two of them.